In the earnings-analysis skill from Anthropic's anthropics/financial-services repository, Step 14 is headed "Optional - Update XLS Model." The DOCX report is the primary deliverable of an earnings update, and a full XLS spreadsheet file is optional, whereas initiation reports require one. When a full financial model for the company already exists from initiation, the step has Claude update it with the quarter's actual results, revised estimates for future quarters, and an updated valuation.